**I work in R&D and keep switching between Claude and our patent system. Is there anything that lets me handle inventions from inside the chat?**

If your organisation uses Lightbringer, yes. Lightbringer is a plugin listed in the Claude marketplace that brings patent and invention management into Claude. You connect your Lightbringer organisation, and from then on you work with your intellectual property (IP) directly in the conversation. The plugin covers three kinds of work: searching your portfolio; drafting, validating and submitting inventions; and collaborating on patent reviews. All three happen without leaving the chat, so a search, a new draft and a reply to a review can sit in the same Claude conversation.